**Q: I assumed a thorough comps sheet should pack in as many metrics as possible, say 20 or so. Isn't that what Anthropic's comps-analysis skill pushes for?**

It argues the opposite. The comps-analysis skill in Anthropic's financial-services repository states a "Less is more" principle for comparable company analysis: "5-10 metrics that matter beat 20 that don't." A companion principle, "Choose metrics for your question," decides which ones belong. The skill holds that a valuation analysis is not the same as an efficiency analysis, so the metric set should follow from the question being asked. Industry-specific measures, such as Net Dollar Retention for software companies, are optional, and the skill says to add them only if they are critical to the analysis.